**Saving a bucket location with a new session**

To have `s3://my-bucket/data.csv` travel with a Claude Managed Agents session (beta) that will run in a self-hosted sandbox, include the path in the request that creates the session. With an existing agent and environment, the Python SDK code is:

```python
session = client.beta.sessions.create(
    agent=agent.id,
    environment_id=environment.id,
    metadata={"input_file": "s3://my-bucket/data.csv"},
)
```

From creation onward, the session holds the path, and your launch code can retrieve it to copy the file into the working directory. The argument that stores it is `metadata` on `client.beta.sessions.create`.